Searching `.env` for anything about file retention turns up nothing, so a developer behind a pottery-studio booking agent assumes that sessions keep their files forever. She is about to roll back self-hosted Claude Managed Agents on Docker Compose.

A missing line doesn't mean no limit. Idle cleanup deletes an idle session's `/workspace` files, and its default limit is 7 days. To turn it off, she first notes any `CMA_SANDBOX_WORKSPACE_KEEP` value in the new `.env`. She then puts this line in both the old and the new `.env`, adding it where it's absent:

```bash
CMA_SANDBOX_WORKSPACE_KEEP=0
```

The line is safe even on a release that has no idle cleanup. A value exported in her terminal would override the `0` in `.env`, so she also clears it before redeploying the old release:

```bash
unset CMA_SANDBOX_WORKSPACE_KEEP
```